An IT consultant bills some clients through PayPal, some through Stripe, and the rest from his accounting ledger. Before approving a round of reminders, he wants to know where each message will actually go.

The invoice-chase skill in Anthropic's Small Business plugin routes each reminder by where the invoice originated. A PayPal invoice sends directly through PayPal, with approval. A Stripe invoice uses Stripe's own reminder, also with approval. Everything else is queued as a real draft in the owner's Gmail or Microsoft 365 mailbox. If no mail connector is set up, the reminder comes back as copy formatted to paste.

The skill regards a queued draft as a meaningful improvement over handing back text, because it lands in the drafts folder where the owner already works and keeps the thread history intact.